**Where `capability_rejected: prompt_too_long` comes from**

An error message that reads `capability_rejected: prompt_too_long` holds a stable token standing in for a cloud provider's own error wording. Such tokens keep Claude Code's automatic retry logic able to identify a rejection after the provider's original text has been replaced, which is otherwise enough to break the recovery path. The product that makes this substitution for cloud providers' errors is Claude apps gateway, the self-hosted gateway from Anthropic.